`limit` is an optional numeric query parameter of List project collaborators in the Claude Compliance API. It sets the maximum number of results that one request returns. The default is 20, the minimum is 1 and the maximum is 100. This request asks for the largest allowed page of a project's collaborators:

```bash
curl "https://api.anthropic.com/v1/compliance/apps/projects/$PROJECT_ID/collaborators?limit=100" \
    -H 'anthropic-version: 2026-10-21' \
    -H "Authorization: Bearer $ANTHROPIC_COMPLIANCE_API_KEY"
```